**The `/mcp` route in Claude's MCP server quickstart**

`app.post('/mcp', ...)` is the Express route that receives MCP requests in Anthropic's stateless JavaScript quickstart server, built on the MCP TypeScript SDK. For each request it creates a fresh server and transport, arranges to close both when the response closes, connects them, and hands over the request. Here `buildServer()` is the quickstart's function that returns an `McpServer` with its tool registered. GET and DELETE on `/mcp` receive HTTP 405 with JSON-RPC error code -32000 and the message "Method not allowed."

```js
app.post('/mcp', async (req, res) => {
  const server = buildServer();
  const transport = new StreamableHTTPServerTransport({ sessionIdGenerator: undefined });
  res.on('close', () => { transport.close(); server.close(); });
  await server.connect(transport);
  await transport.handleRequest(req, res, req.body);
});
```